**Account fields in Tres Finance ERP rules**

The tres-erp-rule-suggestions skill of the TRES Finance plugin lists seven account fields that an ERP rule can set:

```
inventory_account
income_account
expense_account
fee_account
gain_account
loss_account
unrealized_gain_loss_account
```

Assignments use UUIDs taken from `chart_of_accounts.txt`, the file in which the skill records the organization's chart of accounts. The UUID is the value shown in parentheses after the account name.